**I saved a pagination token from a Claude API list fetched newest-first. Could I reuse it, or tweak it, to read from that spot in the opposite direction?**

Neither will work. The token that goes in the `page` query parameter is an opaque cursor, meaning that you take it from a previous response's `next_page` or `prev_page` field and pass it back unchanged. It is also bound to its sort direction. On list endpoints that support sorting, the `order` query parameter takes `asc` or `desc`, and a cursor is valid only with the `order` it was created with. A cursor from a `desc` listing must be sent with `order=desc`. To switch to `asc`, make a request without the old cursor and follow the cursors that the new listing returns.